`ToolResultBlockParam` is one of the key types for programmatic tool calling in the Anthropic C# SDK for the Claude API. It is joined by `ContentBlockParam` and by the code execution tool class `CodeExecutionTool20260120`. Programmatic tool calling is a non-beta feature, so these are non-beta types used with `client.Messages.*`. The non-beta request and response types are imported from one namespace.

```csharp
using Anthropic.Models.Messages; // ToolResultBlockParam, ContentBlockParam, CodeExecutionTool20260120
```